**We review vendor contracts all the time, and I assumed I'd have to explain our deal-breakers to Claude for every single one. Is that right?**

No, you can explain them once by using a Project, which is a place in Claude to upload context and set instructions that apply to every chat inside it. Upload your contract standards, your deal-breakers, and your review criteria to the project a single time. Claude then remembers them for every future contract review you run within that project, with no need to re-explain. This applies to reviews inside the project, so start each new contract review there to keep the standards consistent from one agreement to the next.